**Show token** is the eye icon next to **Token** on an MCP tunnel's detail page in the Claude Console. Clicking it fetches the tunnel token, the secret that your tunnel stack uses to dial in from your network. The copy icon then copies the value so you can place it in the stack's secret store. Each reveal is written to the organization's Compliance API activity log, and so is each rotation of the token. MCP tunnels on Claude Platform are a research preview feature.